The most recent webhook to reach your server isn't necessarily about the most recent change to a Claude API user profile, because user profile events might come late or in the wrong order. These events are part of the organization webhooks beta, and their delivery isn't live. Each one goes out only once the profile shows the change, which means a fresh retrieval returns that state or a newer one. Base decisions on the retrieved `enforcement_actions`, where a resolved action no longer appears.